**Claude Code's `sandbox` setting**

The `sandbox` setting in Claude Code closes a gap that permissions cannot, according to Anthropic's AI-native SDLC playbook (August 21, 2026). Denying the WebFetch tool does not stop a shell command from reaching the network, whereas the OS-level domain allowlist in `network.allowedDomains` blocks egress outright. With `failIfUnavailable` set to true, Claude Code refuses to start when the sandbox cannot initialize. With `allowUnsandboxedCommands` set to false, a command that fails inside the sandbox cannot be retried outside it.

```json
"sandbox": {
  "enabled": true,
  "failIfUnavailable": true,
  "allowUnsandboxedCommands": false,
  "network": { "allowedDomains": ["git.internal.example.com", "registry.npmjs.org"] }
}
```